`connect-betterstack` is the setup skill of the Better Stack plugin for Claude. It does two jobs: it connects the Better Stack MCP server, and it checks that the server works. According to its description, it is meant to be used when the user installs the Better Stack plugin or when the user asks to set it up.